**`AnthropicException` and the classes beneath its reach in Java**

`AnthropicException` is the widest catch in the Claude API Java SDK. It covers what three more specific classes in `com.anthropic.errors` handle. `AnthropicIoException` signals a connection failure, a client timeout or a connection dropped in mid-stream. `AnthropicServiceException` takes every error response plus every error event in a stream, and `SseException` takes stream error events alone.

```java
try {
    // Claude API call
} catch (SseException e) {
    // error event in a stream
} catch (AnthropicServiceException e) {
    // error response
} catch (AnthropicIoException e) {
    // connection or timeout
} catch (AnthropicException e) {
    // widest class last
}
```